**Q: For Zoom Video SDK issues on React Native or Flutter, I'd guess you need version numbers and logs before saying much. Correct?**

Correct. The Zoom plugin in Anthropic's knowledge-work-plugins repository has a Video SDK forum-questions reference whose answer pattern for React Native and Flutter is to ask for the platform version and the SDK wrapper version, and then for minimal reproduction steps and logs. The reference also lists what developers on these platforms commonly ask about: camera and microphone permissions, native build issues, behavior when the app moves between background and foreground, and audio routing and device disconnects. It treats React Native and Flutter together, with the same common asks and the same answer pattern for both.